**The Microsoft 365 connector in Claude Desktop (Claude for Government)**

The Microsoft 365 connector lets Claude search a user's mail, calendar, and files and read their Teams chats. It is available in Claude Desktop for Claude for Government if the organization has set it up. To connect, open Plugins in the sidebar, select the button next to Microsoft 365, and sign in with a Microsoft work account. Claude reaches only what that user can already open. Once connected, Claude can run Microsoft 365 searches without asking the user first.